# Briefing: the financial case for code modernization

**Position.** Among the returns that Anthropic's Code Modernization Playbook lists for updating legacy code, financial gain is presented as the most significant. Its wording is conditional: "Most significantly, code modernization can translate to financial gains."

**Where the savings come from.** The playbook identifies two ways that operational expenses fall. Maintenance costs decrease, and organizations have less need for specialized expertise. Teams that embrace code modernization can then spend more resources on innovation.

A related saving appears in the playbook's discussion of speed and scale. Organizations that use modern programming languages, frameworks and architectures create applications that cope with increased workloads more efficiently than legacy ones do, often while using fewer resources and incurring lower operational costs.

**Outside evidence on company value.** Two third parties are cited.

- A Deloitte study suggests that companies embracing digital transformation initiatives, such as code modernization, have a market value 14% higher than companies that do not embrace them.
- The Harvard Business Review argues that modern architectures increase company valuations, and that they do so by reducing technical risks.

**Attribution.** The 14% figure belongs to Deloitte and the valuation argument belongs to the Harvard Business Review, both as reported in Anthropic's playbook. The playbook says that the Deloitte study "suggests" its finding and that the Harvard Business Review "argues" its point. The claims about maintenance costs, specialized expertise and workload efficiency are made by the playbook itself.